**Close reading: two patterns in a DCF rubric**

A rubric for a discounted cash flow (DCF) model shows how criteria for a Claude Managed Agents outcome (beta) can be phrased. An outcome sets a target result for a session, and a grader evaluates the agent's artifact against the rubric, a required markdown document that describes scoring one criterion at a time. This excerpt contains two kinds of criteria.

```markdown
## Discount Rate
- WACC is calculated with stated assumptions for cost of equity and cost of debt
- Beta, risk-free rate, and equity risk premium are sourced or justified

## Terminal Value
- Uses either perpetuity growth or exit multiple method (stated which)

## Output Quality
- All figures are in a single .xlsx file with clearly labeled sheets
- Key assumptions are on a separate "Assumptions" sheet
- Sensitivity analysis on WACC and terminal growth rate is included
```

*Pattern one: show the reasoning.* The first three lines name no particular discount rate. They ask that assumptions be stated, that inputs be sourced or justified, and that the model say which terminal value method it uses. Either method is acceptable as long as it is declared.

*Pattern two: fix the shape of the deliverable.* The Output Quality lines concern structure: one .xlsx file with clear sheet labels, a sheet named "Assumptions" for the key assumptions, and a sensitivity analysis covering WACC (weighted average cost of capital) and terminal growth rate.

Both patterns yield explicit, gradeable lines, in the same spirit as "The CSV contains a price column with numeric values". This matters because the grader scores each line independently, and a loose line like "The data looks good" leads to noisy evaluations. The grader's output is an explanation: a workbook that falls short gets a summary of passed and failed criteria, and one that meets the rubric gets a confirmation.